**Q: Will I have to click approve three separate times to get the intake documents into my CRM? And we run two CRMs, so which one does it use?**

One approval covers it. In Step 5 of the prospect-intake skill, part of Anthropic's Claude for Financial Advisors plugin, Claude shows you a single summary of what it is about to do once the three outputs are ready. The plan is either to attach A (Prospect Summary), B (Analyst Handoff) and C (What-to-Expect Memo) to the existing contact or opportunity already confirmed, or to create a new contact and attach them there. You give one confirmation for the whole batch, not a separate approval per document.

With more than one CRM connected, Claude uses the one you named as book of record.